**How to bring Claude into a Slack group DM with Claude Tag**

Claude Tag lets Slack users give Claude a task by mentioning @Claude. According to an October 2, 2026 entry in Anthropic's Claude changelog, it also works in group DMs, which are direct message conversations among several people. This suits a task that a few people want to share with Claude, because no channel has to be created for it.

1. Start a new group DM in Slack and choose the colleagues who will share the task.
2. Add Claude as one of the people while creating the group DM. Anthropic's instructions place this step at creation.
3. Mention @Claude in a message and state the request. The changelog's own illustration is a request for an offsite agenda, which Claude answers with a draft.

**What to expect afterward**

An @Claude mention is how the task begins, but it is not the only thing Claude sees. Once it is in the group DM, Claude reads every top-level message there. A top-level message is one posted in the main conversation, as opposed to a reply inside a thread. Claude may also reply without being mentioned, so a message that one colleague addresses to another can still draw a response from Claude.